**I'm guessing Base44 only produces the front end, and someone in engineering still has to supply the database and backend. Is that how it works?**

No. The Claude Marketplace listing for Base44, an app-building platform powered by Claude, says the custom internal tools that teams create and ship on their own come with frontend, backend, database and integrations included. The listing names sales, HR, finance and operations, along with other teams in big organizations, as the groups that use it this way. By that account, a finance team building a tool in Base44 gets the interface, the server-side logic, the data storage and the connections to other systems without a developer supplying those layers separately.